Curiosity about what sits behind a conversation on claude.ai can be settled by reading the text directly. When Claude Sonnet 5.5 is used there or in the Claude apps, it runs with a prompt whose wording anyone can view. That text is the Claude Sonnet 5.5 system prompt, and its page is https://platform.claude.com/docs/en/release-notes/system-prompts/claude-sonnet-5-5.